**Sizing a survival or time-to-progression trial**

When a trial's primary endpoint is survival or time to progression, known as time-to-event, Claude is instructed to base the sample size on patterns from similar trials identified in Phase 1 of the skill's workflow. A disclaimer must accompany the result. The reason given for this fallback is: "Sample size calculator may not support time-to-event." The instruction appears in Step 4 of the clinical-trial-protocol skill, which is part of Anthropic's life-sciences repository.